Plugin shares in the Claude Enterprise Plugins API record who a member has shared their own plugin with. They exist only on member-owned plugins, while organization-owned plugins use installation settings. The API treats shares as read-only, so it can list them but cannot create, change or remove them. A share that appears in the list gives access only while that kind of sharing is turned on for the organization in claude.ai.